**What's the best setup for a very long Claude Code task? Someone on my team mentioned "ralph-wiggum."**

The goal is to let Claude work uninterrupted, and there are three recommended approaches:

1. Prompt Claude to verify its work with a background agent when it is done.
2. Use an agent `Stop` hook to run deterministic checks. Hooks run logic at fixed points in the agent lifecycle, and this option is preferred for auditable workflows.
3. Use the "ralph-wiggum" plugin your teammate mentioned.

Be aware that ralph-wiggum is a community plugin. Community plugins are not reviewed or sanctioned by Anthropic, so check with your administrator before installing one in a managed environment.